Harvey tested Claude Opus 4.6 in two ways during early access, the period before the model's public launch. Its research team brought in experienced lawyers to try the model on legal tasks, and it ran the model through BigLaw Bench, Harvey's benchmark for real-world legal work. Anthropic's February 9, 2026 article reported that one of Harvey's internal lawyers ran a single query and said the output felt "smart and analytical, like it's actually thinking."